# How to wrap a Claude Managed Agents task in one Python function

Suppose a script already holds the IDs of an agent (model, system prompt and tools) and an environment (the sandbox configuration), and you want a helper that runs one task and returns the agent's text. Claude Managed Agents is in beta, and the Python SDK calls sit under `client.beta`.

1. Start a session, the running agent instance, by passing the agent's ID as `agent` and the environment's ID as `environment_id`. Keep `session.id`.
2. Open the event stream before sending anything.
3. From inside the open stream, send the task as an event of type `user.message` whose `content` is a list holding a text block.
4. Loop over the stream, branch on `event.type`, and stop at `session.status_idle`.

```python
from anthropic import Anthropic

client = Anthropic()

def run_task(agent_id, environment_id, task):
    session = client.beta.sessions.create(
        agent=agent_id,
        environment_id=environment_id,
        title="Quickstart session",
    )
    parts = []
    with client.beta.sessions.events.stream(session.id) as stream:
        client.beta.sessions.events.send(
            session.id,
            events=[
                {
                    "type": "user.message",
                    "content": [{"type": "text", "text": task}],
                },
            ],
        )
        for event in stream:
            match event.type:
                case "agent.message":
                    for block in event.content:
                        if block.type == "text":
                            parts.append(block.text)
                case "agent.tool_use":
                    print(f"tool: {event.name}")
                case "session.status_idle":
                    break
    return "".join(parts)
```

An `agent.message` event holds its content as blocks in `event.content`, so the helper checks `block.type == "text"` before it reads `block.text`. An `agent.tool_use` event reports which tool was called through `event.name`, with values such as `write` or `bash`. The `session.status_idle` event means the agent has finished, which is why the loop breaks there and the collected text is returned.